A museum's ticketing team marks each of its Claude projects with the exhibition it supports. The developer of the curators' budget sheet currently downloads all usage and discards most of it in a loop, just to show one exhibition.

Claude Platform's Usage and Cost Analytics API can narrow the report with a project tag filter, which is in beta under the header `analytics-usage-cost-2026-08-24`. With a tag key of `exhibition`, the URL form is:

```
tags[claude_project][exhibition][]=Textiles
```

The key and value are the museum's own, while `claude_project` stays as written. Only usage that has that value for the tag comes back.

The filter's key and value are part of the URL, so `exhibition` and `Textiles` can appear in request logs. Moving the call to the SDK or the `ant` CLI doesn't change that, because both put the same forms in the URL.